**"The block is bound to a different conversation" on every turn. Permanent?**

*We went back to 0.16.x of self-hosted Claude Managed Agents yesterday, and one long session now fails each time. A teammate on another provider sees only a 400.*

No, both sessions can continue after your next upgrade. You and your teammate are likely seeing the same `model_request_failed_error`, which is worded differently by provider after a rollback to 0.16.x or earlier:

- Claude API: `The block is bound to a different conversation`
- Other providers: `the model request failed with status 400`

These releases can't always continue a session that the newer release served, so use a new session in the meantime. The outlook differs for `unknown_error`, which means that the session has ended for good.